You send a message from a chat platform, and your Claude Code terminal shows it arriving, followed by a tool call and a short confirmation like "sent", yet Claude's answer is nowhere on the screen. That is expected: the reply text is delivered to the platform on the other side, so look for it there. This is how replies work with channels, the research preview MCP servers that push events into an open session and can also carry Claude's responses back.